**Turning on an Anthropic API beta from Python agent code**

An extended context window was available as an Anthropic API beta feature, identified by the string `"context-1m-2025-08-07"`, when release 0.1.12 of the Python Claude Agent SDK came out. That release gave SDK applications a place to enable API beta features, and this string was the value it supported at the time. The place is an option on `ClaudeAgentOptions` called `betas`.